One Admin API request can fully separate a workspace from your own bucket in the Enterprise Frontier Safeguards (EFS) beta. Two fields may name the bucket, so check each of them. A request that changes only `safeguards_storage` needs `transcripts_storage` added when that field names the bucket as well. The bucket gets no further Transcripts or Safety Case files from the workspace when both fields carry the detach value, which is type `internal`, written `{"type": "internal"}`.